Four things can happen to the token refresh while the Claude API validates an MCP OAuth credential in a Managed Agents vault. With no stored refresh token there is no exchange, reported as `"no_refresh_token"`. A DNS, TLS or connection error that keeps the token endpoint out of reach is `"connect_error"`. An error response from the token endpoint is `"failed"`, and a newly issued access token is `"succeeded"`. The beta `mcp_oauth_validate` endpoint returns the applicable value in `refresh.status`.